For Python, the worker's tool call limit is what turns a hung MCP call into an error tool result when the MCP client sets no timeout. This concerns self-hosted workers in Claude Managed Agents, a beta feature, that wrap an MCP server. The limit is reached after 325 seconds, and the error tool result does not arrive before then. In this role the limit is known as a backstop, a fallback that fires because the client has no timeout of its own.